**An agent that reads C code for memory-safety bugs**

Security teams want to find memory-safety bugs before attackers do, and two familiar classes of tooling make that hard. Static analyzers emit so many false positives that reviewers stop reading the output. Fuzzers find nothing until someone has written a harness by hand for each entry point.

"The vulnerability detection agent", a Claude Cookbook tutorial published on April 22, 2026, takes another route. It uses the Claude Agent SDK for Python with the model `claude-opus-4-7` to build an agent that reads source code, reasons about which inputs could corrupt memory, and writes findings that a reviewer can act on. The agent threat-models a C target, hunts for memory-safety bugs, and triages what it finds into a structured report.

File access needs no custom code. The find loop, the agentic stage that searches for bugs, works through three tools built into Claude Code: `Read`, `Grep` and `Glob`.

The pipeline uses two SDK entry points:

1. **Threat model.** A multi-turn `ClaudeSDKClient` session produces `THREAT_MODEL.md`, which describes what could go wrong with the system, who would do it, and which outcomes matter.
2. **Find, triage, report.** These stages are chained as separate `query()` calls that emit schema-conformant JSON.

A reader needs Python fundamentals, including `async`/`await`, and enough C to follow a 45-line file and recognize a `memcpy`. One further prerequisite applies to any real target: authorization to assess the code that the agent is pointed at.